Two placement rules govern `SystemMessageParam`, the mid-conversation system message of the Anthropic C# SDK for the Claude API. The entry before it in `Messages` has to be a user message. After it comes either nothing, because it closes the list, or an assistant turn.

```csharp
// As the final entry, directly after a user message:
messages.Add(new UserMessageParam { Content = "Now review the calling code." });
messages.Add(new SystemMessageParam { Content = "From now on, include type annotations." });
```